Sightings sent to a birdwatching log often leave out the location and the bird's sex. The developer marked both fields `nullable` and got a 400 error from the Claude API.

Structured outputs, the feature that fits replies to a JSON schema, don't take OpenAPI's `nullable`. A plain field uses a type list that includes `null`. A schema with `enum`, `const` or `allOf` is the exception: it becomes one branch of an `anyOf`, with `{"type": "null"}` as the other.

```json
{
  "type": "object",
  "properties": {
    "location": { "type": ["string", "null"] },
    "sex": {
      "anyOf": [
        { "type": "string", "enum": ["male", "female"] },
        { "type": "null" }
      ]
    }
  },
  "required": ["location", "sex"],
  "additionalProperties": false
}
```

On Claude 5.5 and earlier models, properties that allow `null` count toward the limit on union types, and some other rules differ as well.